**Is traffic still encrypted after it leaves the MCP tunnel proxy?**

Our Claude Enterprise tunnel has a route whose address starts with `http://`. How do I encrypt that last stretch?

**Answer:** With an `http://` route, it's unencrypted. The tunnel's TLS session ends at your proxy, which decrypts each request and forwards it along a route to the MCP server. What happens on this final hop depends on the route's scheme.

If your network needs encryption beyond the proxy, use an `https://` route. These routes need a certificate authority (CA) setting in the proxy settings, so changing the scheme isn't the only step. Require OAuth on the MCP server with either scheme, because the proxy doesn't authenticate its caller.